**Choosing a topic for the decision-model exercise**

The decision-model exercise in AI Fluency for Scientists (beta), a Claude Academy course, has Claude build a table of criteria, weights and option scores for a choice. It begins with picking a real decision from your work that has two to four options. Suggested examples are which instrument to buy, which method to use, or which journal to submit to. The decision must be one that your data-sharing rules allow you to discuss.